Setup in minutes for any data source, along with a free way to begin, is what one Claude marketplace listing tells prospective users to expect. The data sources meant are enterprise systems such as Salesforce, Snowflake and NetSuite, which Claude reaches through a hosted Model Context Protocol (MCP) server. Both the speed claim and the free start come from the listing for CData Connect AI.